**Limiting the permission rules developers bring to Claude Code**

By default, Claude Code combines permission rules from every settings level, including those developers write in their own settings. An administrator who wants to narrow which of those developer-written rules take effect has a dedicated key for the job. It belongs to the group of keys that only managed settings can set, and its name is `allowManagedPermissionRulesOnly`.